Hassan owns two car repair garages. Most customers find him on Google and then phone or drive over, so website visits tell him little. He wants to know which garage gets more calls and route lookups, what reviewers are saying, and whether he can put out an update.

The google-business-profile skill in the Windsor.ai for Web Analytics plugin for Claude covers this ground. Working with Google Business Profile through Windsor.ai, it handles location views, clicks, calls, direction requests and search keywords, along with reviews and ratings, and local posts and photos. The plugin's listing also includes confirmed changes, such as publishing or updating, so the skill goes beyond reading figures. Hassan can ask Claude about calls and direction requests for his locations, look at his ratings, and confirm a change when he wants one published.